A game studio stores its character dialogue agents in the same repository as READMEs and build pipeline configuration. The developer hesitates to point a sync command at the root, fearing that those files will become resources.

`ant apply`, the CLI command (version 1.30.0 or later) that creates and updates Claude API resources from files, infers a kind from a top-level `type` field, the containing directory such as `agents/`, or a file name prefix. During a directory walk, files that match none of those rules are skipped, so `ant apply .` passes over READMEs and CI configuration.

Naming an unmatched file on the command line changes the outcome:

```bash
ant apply README.md
```

An unmatched Markdown file named this way is treated as an agent, so this command would handle the README as one. An unmatched YAML or JSON file that is named produces an error.